Claude Code's prompt cache, which lets the server reuse the processed start of a request, has a time limit. It expires after an hour on a subscription and after five minutes on an API key, and every turn resets the clock. An environment setting extends the API key limit to an hour:

```
ENABLE_PROMPT_CACHING_1H=1
```

Coming back after expiry means the next turn prefills the whole conversation again. Resuming an old session almost always has that effect as well, since the cache is usually gone by then and the system prompt gets rebuilt at launch anyway.